Which Claude model answers a request is decided by the endpoint URL when the request goes to Claude Models on Google Cloud (Google managed), part of Google Cloud's Agent Platform. For that reason a hand-written cURL body carries no model name at all, as in this one:

```json
{
  "anthropic_version": "vertex-2023-10-16",
  "max_tokens": 1024,
  "messages": [{"role": "user", "content": "Hey Claude!"}]
}
```

The field that gets omitted is `model`. Developers on the Anthropic SDK don't remove it from their code: they still supply `model`, and the SDK relocates that value into the URL for them.